REFERENCE-DATA.md, the reference guide of the anthropics/healthcare fraud-detection skill, explains a 404 on a federal fetch as a sign that the filename pattern shifted. NCCI, PFS and AOC (add-on code) files do this every few quarters. The fix is to search `data.cms.gov` or the dataset's CMS landing page for the current filename, then bump the URL template in `SOURCES`, inside `scripts/fetch-reference.js`. The `ingest` spec stays as it is unless the file shape changed too.